A self-hosted Agent Proxy is the proxy through which Claude Tag sessions in a self-hosted environment, which run on runners inside your network, use the connectors an admin adds. It refuses session requests to link-local addresses and to known cloud metadata addresses, but it does connect to private address ranges. An Anthropic-hosted environment differs on that last point, because private and internal network addresses stay blocked there.